**Questions to Settle Before Adopting the Taokeh Connector for Claude**

*What does the connector do?*
Listed in the Claude marketplace, the Taokeh connector ties Claude to one company in the Taokeh accounting software. Claude can read that company's live books and file drafts, and a person approves those drafts in Taokeh. Nothing posts by itself.

*What does it cost, and can it be tried first?*
The price is RM29/month as an add-on, and a Taokeh account (taokeh.my) is required. The connector is included in the 14-day free trial.

*How is access granted?*
Sign-in is by OAuth. A consent screen appears before anything is granted, and it names both the company and the access being given.

*How many companies does one connection reach?*
It reaches one. Each connection is bound to the company named on the consent screen.

*Who reads the documents, Claude or Taokeh?*
Claude reads them. The Taokeh listing says that Taokeh's server never calls a language model on connector requests. The listing gives the server three jobs: it checks the fields that Claude sends, it recomputes the arithmetic, and it files the draft.

*Are bank statement lines handled without a person?*
They are not. Bank statement lines go to a review queue, and a person confirms every line there.